ListenersManager is the component of the Claude Agent SDK email-agent demo (in anthropics/claude-agent-sdk-demos) that dispatches email events to listeners, the TypeScript files that respond to them. When a new email produces an `email_received` event, ListenersManager finds the matching listeners and invokes each one as `handler(email, context)`. After a listener returns its result, ListenersManager logs the execution.